# Lab: from an agent definition to a stored `wag` credential

In this lab, an agent on self-hosted Claude Managed Agents gets access to an MCP server through a workload authorization grant (beta), which lets the server obtain an OAuth access token for the agent in place of a token that you supply. The operator has already enabled grants. Repeat the lab for each agent that calls the MCP server.

**Part A: prepare.** Declare the MCP server on the agent, with its toolset and its exact URL. Don't declare it on the session, and give it no `auth` field. Next, have the authorization server allow the agent's ID, plus the ID of each subagent that calls the MCP server, for this MCP server and scope.

**Part B: add the credential.** Create a vault, then send this request with your vault's ID in the path:

```bash
curl -sS --fail-with-body "$ANTHROPIC_BASE_URL/v1/vaults/vlt_011CZkZDLs7fYzm3hXhGLUvx/credentials" \
  -H "x-api-key: $ANTHROPIC_API_KEY" \
  -H "anthropic-version: 2026-10-21" \
  -H "anthropic-beta: managed-agents-2026-04-01,self-hosted-2026-12-01" \
  -H "content-type: application/json" \
  -d '{
    "display_name": "Tickets",
    "auth": {
      "type": "wag",
      "mcp_server_url": "https://mcp.example.com/tickets",
      "scope": "tickets:read"
    }
  }'
```

If you use single sign-on, swap the `x-api-key` header for `Authorization: Bearer <token>`.

The `auth` object carries three fields. `type` is `wag`, `mcp_server_url` names the MCP server, and `scope` is a list separated by spaces. When `scope` is absent, the authorization server's rules set the access. A Keycloak setup must always include it.

**Part C: inspect the reply.** Compare the response with what you sent. Here, the scope must come back as `tickets:read`. Should the scope, or a tenant that you sent, be missing or `null`, delete the credential and add it again with this cURL request or with the `ant` CLI, passing `auth` in its `--auth` flag.